# Worked example: Claude Code on Google Cloud's Agent Platform behind a gateway

Priya's organization runs an LLM gateway, a proxy between Claude Code and the model provider. The gateway team told her that it routes to Google Cloud's Agent Platform, that most models are served from `us-east5`, and that one Sonnet model is served from `europe-west1`. She uses Zsh.

**Routing and authentication.** She starts with five variables, putting her own project ID where the placeholder stands:

```bash
export ANTHROPIC_VERTEX_BASE_URL=https://llm-gateway.example.com/vertex
export ANTHROPIC_VERTEX_PROJECT_ID=your-gcp-project-id
export CLAUDE_CODE_SKIP_VERTEX_AUTH=1
export CLAUDE_CODE_USE_VERTEX=1
export CLOUD_ML_REGION=us-east5
```

The project ID and the region need real values even though a gateway sits in the middle, because Claude Code writes both into the path of every request that it sends to the gateway. `CLAUDE_CODE_SKIP_VERTEX_AUTH=1` is there because the Google Cloud credentials live at the gateway, so Claude Code should not sign requests with them. The Amazon Bedrock and Claude Platform on AWS setups have skip-auth variables with the same purpose.

**The model in another region.** `CLOUD_ML_REGION` doesn't describe the model that lives in Europe. Region overrides work through a gateway too: each model served from a different region gets its matching `VERTEX_REGION_CLAUDE_*` variable. Priya looks up the exact name in the Claude Code environment variables reference and adds one line:

```bash
export VERTEX_REGION_CLAUDE_4_6_SONNET=europe-west1
```

Had a second model been served outside `us-east5`, it would have needed a variable of its own.

**Checking the result.** From the same shell she starts `claude` and runs `/status`. The **Status** tab shows a `Vertex base URL` row and `GCP auth skipped`. A missing base URL row would have meant that the variable never reached the session.